# Code review: an action handler for the email agent demo

A contributor submitted this TypeScript excerpt of an action handler for the email agent in anthropics/claude-agent-sdk-demos. The review checks it against the demo's UI State and Components Specification. `context` is the handler's `ActionContext`, and `expense` was built earlier in the function.

```typescript
const state = await context.uiState.get<FinancialDashboardState>('financial_dashboard');
state.expenses.push(expense);
context.notify('Expense added', 'success');
return {
  success: true,
  components: [{ componentId: 'spending_chart' }]
};
```

**The read can be null, and nothing is saved.** The `add_expense` example action declares the variable with `let`, swaps in an empty initial object when `get` comes back null, changes that object, and then persists all of it with `set`. The submission skips both the fallback and the write.

**`notify` has one argument too many.** The optional `'info'`, `'success'`, `'warning'` or `'error'` type belongs to `ComponentContext.notify`. On `ActionContext` the method accepts just the message. If the aim is more output, the action's context also has `addAssistantMessage(content)`, `addUserMessage(content)` and `log(message, data?)`, alongside `emailAPI`, `callAgent(options)` and `sendEmail(params)`.

**`message` is missing.** `ActionResult` requires both `success` and `message`. The rest is optional: `data`, `suggestedActions`, `refreshInbox` and the newly added `components`, a `ComponentInstance[]` of things to render.

**The instance is incomplete.** Besides `componentId`, which names the component template, each `ComponentInstance` needs an `instanceId` unique to the render and a `stateId` for the UI state it binds to. All three are strings.

```typescript
const stateId = 'financial_dashboard';
let state = await context.uiState.get<FinancialDashboardState>(stateId);
if (!state) {
  state = { expenses: [], income: [], categories: {}, monthlyTotals: {} };
}
state.expenses.push(expense);
await context.uiState.set(stateId, state);
context.notify('Expense added');
return {
  success: true,
  message: 'Expense added',
  components: [{ instanceId: `comp_${Date.now()}`, componentId: 'spending_chart', stateId }]
};
```